Claude Haiku 5.5 is rated Fastest for comparative latency, Claude Sonnet 5.6 is rated Fast, and Claude Opus 5.6 and Claude Fable 5.2 are both rated Moderate. These labels compare the models within the current Claude lineup and are not fixed response times. The latency a request really sees depends on how long the prompt is, how long the output is and how much thinking effort is used.